Each `source-extract` subagent in the alts-brief skill of Anthropic's Claude for Financial Advisors plugin returns a filled schema block of raw figures. It does not summarize, flag or size anything against the IPS (investment policy statement) target; the main agent does that in Steps 3 and 4. A platform's part of the brief is written only from its read's block or from an inline read by the main agent, keeping any qualifier the platform states (an estimate, "approximately", a range, different as-of dates), `NOTHING FOUND` lines and "— pending" cells. A tool search does not count as a read.